**Amazon Bedrock and header validation in Claude Code**

On Amazon Bedrock or another third-party cloud provider, Claude Code does not inspect header values for unusable characters before sending a request. That inspection happens when Claude Code talks to the Claude API directly or reaches it through an LLM gateway. In those two cases, a line break, NUL byte or character above `U+00FF` in a header value stops the request and produces the invalid request header value error.